A consultant built a workshop around an earlier copy of Anthropic's trip-planning example. Her slides show the old commands and variable names, and she wants to check them against the code as it stood before it was relocated.

That code can still be found by its commit. The last version of the road trip planner that lived in the anthropics/claude-cookbooks repository is at commit `a97b9a2`, under `managed_agents/roadtrip_planner`:

```
https://github.com/anthropics/claude-cookbooks/tree/a97b9a2dc300635f0c26b5e05d0b54bbe0279ee5/managed_agents/roadtrip_planner
```

She needs the commit link because this Claude Managed Agents example now lives in anthropics/claude-quickstarts at `managed-agents/roadtrip-planner`. The move removed `npm run setup` and `npm run teardown`, replaced `.env.local` with `.env`, and renamed the `ROADTRIP_PLANNER_*` IDs to `CLAUDE_*`. For slides that use the older names, commit `a97b9a2` is the version to compare against.